**Finding out what happened to a request in a Message Batch**

A request sent in a Message Batch through the Claude API's beta Message Batches API can succeed, fail, or never be attempted. Success yields a Message output, and failure yields an error response. When no processing was attempted, the caller instead gets the reason, with cancellation and expiration given as examples. All three kinds of content are reported through the result type `BetaMessageBatchResult`.